Running `claude-fable-5-2`, `claude-fable-5-1` or `claude-fable-5`? Those models can have a prompt cache miss traced to its cause, as can `claude-mythos-5-2`, `claude-mythos-5-1`, `claude-mythos-5` and `claude-mythos-preview`. Opus coverage consists of `claude-opus-5-6`, `claude-opus-5-5`, `claude-opus-5`, `claude-opus-4-8`, `claude-opus-4-7`, `claude-opus-4-6` and `claude-opus-4-5-20251101`. Sonnet users are covered on `claude-sonnet-5-6`, `claude-sonnet-5-5`, `claude-sonnet-5` and `claude-sonnet-4-6`, and Haiku users on `claude-haiku-5-5` and `claude-haiku-4-5-20251001`. The capability is cache diagnostics, with stable status on Claude Models on Google Cloud (Anthropic managed) and on the Claude API.